**Q: Got a file ID. Anthropic Python SDK. How do I get the contents versus just the info about the file?**

Two different methods on `client.files` handle these jobs, and both take `file_id`.

```python
content = client.files.download(file_id)            # GET /v1/files/{file_id}/content
meta = client.files.retrieve_metadata(file_id)      # GET /v1/files/{file_id}
```

To fetch the content, call `client.files.download(file_id)`. It requests `/v1/files/{file_id}/content` and returns a `BinaryAPIResponse`. For the information about the file, call `client.files.retrieve_metadata(file_id)`, which requests `/v1/files/{file_id}` without the `/content` suffix and returns `FileMetadata`. The metadata method's name is `retrieve_metadata`, not the plain `retrieve` used on resources such as `client.models`.